A ski resort's guest app already describes its functions as Python dictionaries. The developer wants the rarely needed ones held back until Claude looks for them, but can't tell whether that calls for a wrapper object or a setting inside the schema.

Neither is needed with the tool search tool on Claude Platform. In the Python SDK, a deferred tool, meaning one that loads only when a search discovers it, is the ordinary dictionary plus a single key. `defer_loading` sits beside `name`, `description` and `input_schema`, at the same level:

```python
{
    "name": "get_weather",
    "description": "Get the weather at a specific location",
    "input_schema": {
        "type": "object",
        "properties": {"location": {"type": "string"}},
        "required": ["location"],
    },
    "defer_loading": True,
}
```

The dictionary goes in the `tools` list of `client.messages.create` together with a non-deferred search entry such as `{"type": "tool_search_tool_regex_20251119", "name": "tool_search_tool_regex"}`. The feature works on Claude 4.5 and later models, including `claude-opus-5-6`.